Some Zoom skills travel together in the Zoom plugin's example `zoom-general` router from the knowledge-work-plugins repository. A Component View primary brings `zoom-meeting-sdk-web` along. `contact-center` and `virtual-agent` pull each other in when one leads and the query also signals the other. Because event channels often pair with REST resource management, webhooks or websockets bring in `zoom-rest-api`, and a query with both MCP and REST signals gets `zoom-rest-api` plus `zoom-mcp`. These pairing rules are part of `buildChain`.

```ts
if (primary === 'zoom-meeting-sdk-web-component-view') chain.add('zoom-meeting-sdk-web');

// Cross-surface chaining.
if (primary === 'contact-center' && s.virtualAgent) chain.add('virtual-agent');
if (primary === 'virtual-agent' && s.contactCenter) chain.add('contact-center');
```